`"log_only"` (Go: `environments.MemorySyncDeletionsLogOnly`) is a value for the `EnvironmentWorker` option `memory_sync_deletions`, which controls whether an agent's local deletions reach the memory store in self-hosted Claude Managed Agents sandboxes (beta). In this mode the worker performs the same checks as under `"enabled"`, but it only logs the memories it would have deleted. Use it to observe your workers' deletion decisions before relying on the enabled mode.